**Telling sellers and their terms apart in a shopping deployment**

On a marketplace, the platform and an individual seller may have different terms. The commerce-merchant-operations skill in Anthropic's anthropics/commerce-agents repository addresses this for shopping deployments in its marketplace rules: where the two sets of terms differ, policy results say which party they belong to, and those results come from `search_policies`. The same rules treat the seller as a dimension of search, displayed by the components and expressed through `SearchFilters.attributes`.